`organization_ids[]` is an optional query parameter of the Compliance API's List remote sessions endpoint, `GET /v1/compliance/apps/sessions/remote`, which lists Cowork sessions that run in Anthropic-managed cloud environments. It narrows the results to specific child organizations and accepts up to 500 identifiers. When it is omitted, the endpoint enumerates every child organization that the key may read.

```http
GET /v1/compliance/apps/sessions/remote?organization_ids[]=<first_org_id>&organization_ids[]=<second_org_id>
```